**One plugin command, different behavior per environment**

A single Claude Code plugin command can act differently for dev, staging and prod if the environment name passed as its argument selects the configuration to load. The frontmatter field `argument-hint: [dev|staging|prod]` lists the expected values, and the file reference inserts `$1`, the first argument, into a path inside the plugin directory:

```markdown
Environment config: @${CLAUDE_PLUGIN_ROOT}/config/$1.json
```

In the plugin-features reference of Anthropic's plugin-dev command-development skill, this design is Pattern 4, "Environment-Aware Commands".